Legal project management has its own entry among the registries that the Legal Builder Hub plugin watches by default. The Legal Builder Hub is the community skill discovery and installation plugin in Anthropic's claude-for-legal repository. The registry covering this topic is credited to Scott Margetts / LegalOps Consulting. Its name is lpm-skills, and its GitHub address is `github.com/legalopsconsulting/lpm-skills`.